**Ruby shop, with one TypeScript service on the side. Where does each Claude SDK get a tool's schema from if I don't supply JSON?**

It derives the schema from your code, as long as you use the Tool Runner, which is a beta feature of the Claude SDKs. In Ruby the input is a `BaseTool` subclass, and in TypeScript it is a Zod schema. The full mapping covers five languages:

| SDK language | Schema generated from |
|---|---|
| Python | function signatures |
| TypeScript | Zod schemas |
| Java | annotated classes |
| Go | `jsonschema` struct tags |
| Ruby | `BaseTool` subclasses |

In each case the Tool Runner produces the JSON schema that describes the tool's inputs to Claude, and you don't write it by hand. PHP isn't on this list, because its `BetaRunnableTool` wraps a hand-written schema.